An application can have OpenTelemetry set up for the Anthropic TypeScript SDK and still want one particular client left out of it. That choice is made per client, at construction time, so a traced client and an untraced client can be created side by side. To opt a client out, give its `openTelemetry` constructor option the value `false`.

```typescript
import Anthropic from "@anthropic-ai/sdk";

const client = new Anthropic();
const quietClient = new Anthropic({ openTelemetry: false }); // OpenTelemetry off
```